A furniture designer holds a patent on the look of a chair and spots a similar chair in a retailer's catalog. The legs differ a little, and she asks her counsel how the two get compared. The infringement-triage skill in the ip-legal plugin of anthropics/claude-for-legal applies the ordinary-observer test of *Egyptian Goddess, Inc. v. Swisa, Inc.*, 543 F.3d 665 (Fed. Cir. 2008) (en banc) to design patents. The question is whether an ordinary observer, familiar with the prior art designs, would be deceived into thinking the accused design is the same as the patented one. The comparison covers overall ornamental appearance, not individual elements. The accused product must appropriate the novelty that distinguishes the patented design from the prior art. "Point of novelty" survives as a guidepost inside the test, not as a separate test. The skill flags issues without assessing infringement.